The Hostinger Connector plugin for Claude Code supports two ways of authenticating with Hostinger. The first is a browser sign-in using OAuth, which happens the first time the plugin is used. The second is to set a `HOSTINGER_API_TOKEN`, a token obtained from hPanel. Either method gives Claude access to the user's Hostinger services through Hostinger's remote MCP server.